**`completionExecutor` ties an `ExecutorService` to the client's lifetime**

`completionExecutor`, available in the latest Anthropic Java SDK, sets the executor that handles a client's async requests and callbacks. When the executor you pass is an `ExecutorService`, closing the client shuts that executor down. Give each client an executor of its own, not one used by other clients or by the rest of the application.

```java
AnthropicClientAsync client = AnthropicOkHttpClientAsync.builder()
    .fromEnv()
    .completionExecutor(Executors.newCachedThreadPool())
    .build();
```

Creating the pool inline, as here, keeps it out of reach of other code.